**Pulling usage and cost reports on Google Cloud**

To see an organization's usage or cost on Claude Models on Google Cloud (Anthropic managed) with a predefined IAM role, a caller needs `roles/claude.admin`, as User and Viewer leave reporting out. Cost data at `GET /v1/organizations/analytics/cost` is checked against `costAnalytics.list`. Usage data is available from `GET /v1/organizations/usage_report/messages` and `GET /v1/organizations/analytics/usage`, and either of those calls requires `usageAnalytics.list`.